A web hosting company opens a Slack channel for each outage, uses Claude Tag in it, and removes the channel from Claude Tag once service is restored. The postmortem tool then tries to read the transcript and finds nothing.

The order has to be reversed. A Claude Enterprise organization must export any Claude Tag transcript it needs from the Compliance API before removing a channel or disconnecting a workspace, because both actions delete transcripts. The remote session messages endpoint takes a Compliance Access Key with the `read:compliance_user_data` scope:

```bash
curl --fail-with-body -sS \
  "https://api.anthropic.com/v1/compliance/apps/sessions/remote/$SESSION_ID/messages" \
  -H "x-api-key: $ANTHROPIC_COMPLIANCE_ACCESS_KEY" \
  -H "anthropic-version: 2026-10-21"
```

The tool paginates with `page` until `next_page` is `null`. The transcript is also not a full channel record, since Claude doesn't receive every Slack post. For a postmortem that needs every post, the company should keep its own Slack history.